**Typing a struct for Claude Academy enrollments. Which fields need to be nullable?**

Four fields of an Admin API enrollment can be `null`, each for its own reason:

- `actor.email_address`: the member has no verified email address.
- `course_title`: the course isn't offered to your organization. Otherwise it holds the title in English.
- `badge_issued_at`: the member doesn't have the course's badge.
- `status.completed_at`: the completion date isn't known.

Two of these can also be missing altogether. `status.completed_at` exists only when `status.type` is `completed`, and `actor.email_address` exists only when `actor.type` is `user_actor`. For lookups, `course_id` identifies the course when the title is `null`, and `actor.user_id` identifies a member who has no email address.